Traffic from a comic-book recommendation engine to the Claude API doubled last Tuesday, and its developer wants to trace what her own team did that day. She filters the audit feed for the entries about access to the organization's data and sees nothing useful.

Her filter selects `anthropic_access`, the activity written by Access Transparency. That Claude Platform feature, available to eligible customers, records human views of covered content by Anthropic personnel. What the organization itself does falls outside its scope.

The team's API calls, admin actions and Compliance API reads are covered by the standard event types of the Compliance API Activity Feed. Both kinds of activity arrive on the same feed, so she keeps her connection and changes the filter: standard event types for her own organization's behavior, and `anthropic_access` for views by Anthropic employees.